A backend engineer has learned that his assistant answers better when its instructions include many worked examples, but the long instructions worry the person who pays the bills. He looks for a team that kept the examples and managed the cost.

Cove, a visual AI workspace that used Claude 3.5 Sonnet and Claude 3 Haiku, is one such team. Co-founder and engineering lead Mike Chu named two key differentiators: Claude's large context window, meaning the amount of material the model can take in at once, and prompt caching, which stores part of a prompt for reuse. "Claude's larger context window allows for nuanced steering of responses in a cost-effective way," he said. He also described what Cove stored: "We cache about 70% of our prompt, mostly examples that drive good outcomes for our users."